**Six models common to every platform**

Claude Opus 5.5, Claude Opus 5, Claude Opus 4.8, Claude Sonnet 5.5, Claude Sonnet 5 and Claude Haiku 5.5 support the browser and computer use SDK toolsets wherever those beta Python and TypeScript classes are offered. That covers the Claude API, Claude Models on Google Cloud (Anthropic managed and Google managed), Amazon Bedrock, Claude Platform on AWS, and Microsoft Foundry hosted on Anthropic or on Azure, always through the Messages API. The other supported models are each missing from at least one of these platforms.